**Q: I tweaked the last user message of a saved chat, sent it to Claude Haiku 5.5, and got back an empty array. So enforcement is off for us?**

That conclusion doesn't follow: an empty array proves nothing about the preserved-thinking check. A valid probe needs a history that Claude Haiku 5.5, the model you target, produced itself, edited so that a `thinking` block comes after the edit. Changing only the last message leaves no block after it. Send the probe with the `thinking-binding-controls-2026-08-01` beta header and without `prefix_mismatch_behavior`.

Send the unedited history too, as a control. A 400 counts as the check's error only if the unedited request doesn't get it. `thinking_mismatch_allowed` entries mean the blocks failed but no error came back. With the field unset on this model, either result promises nothing about later requests.